Ravi coordinates support shifts and mentions `@Claude` in his team's Slack channel to summarize a handover. The reply he gets is a notice: "Claude is disabled in this channel".

For Claude Tag, Claude's Slack integration, this notice means the product is turned off at one of three levels: the channel itself, the workspace the channel belongs to, or the whole organization. Fixing it takes the Claude admin, the person who manages the organization's Claude account at claude.ai, so Ravi sends the notice there.

A related notice starts "Claude is off in channels shared across your Slack workspaces". It needs the same admin. For both notices, Ravi can point the admin to the troubleshooting entry titled "Claude is disabled in this channel".